**Q: My understanding was that the Python MCP tutorial client treats each query as a fresh start and sends tool results back one at a time. Is that right?**

Both points are mistaken. The Python client from the Model Context Protocol (MCP) tutorial keeps the conversation between queries, which is why follow-up questions work. And when Claude requests several tools in a turn, the client runs every call first, then answers them all in one message:

```python
self.messages.append({"role": "assistant", "content": response.content})
self.messages.append({"role": "user", "content": tool_results})
```

The assistant message is replayed exactly as Claude returned it, thinking blocks included, and `tool_results` answers all of its `tool_use` blocks in a single user message. The Messages API rejects a conversation where those two do not line up.